**Q: For Claude Security knowledge document updates in the Compliance API, can I distinguish a rename from a text edit? And if `updated_fields` is empty, I take it nothing actually changed?**

You can tell them apart, but an empty list does not mean a no-op. On `claude_security_knowledge_document_updated`, the activity that `GET /v1/compliance/activities` returns when a Claude Security scan project's knowledge document is changed, the optional `updated_fields` array of strings lists the parts that changed. "content" means the document's text, and "name" means its name.

```json
{
  "type": "claude_security_knowledge_document_updated",
  "updated_fields": ["name"]
}
```

That excerpt, with other fields omitted, shows a rename. When `updated_fields` is absent or empty, the event simply did not record which parts were changed.